**`reach: null` in the Plugins API**

`null` in a plugin version's `reach` field means unclassified and should not be read as `contained`. The Claude Enterprise Plugins API can return it in two situations: the version was stored before components were recorded, or reach could not be determined because a skill's `SKILL.md` or a command file was unreadable. An MCP server or CLI declaration still yields `remote` despite an unreadable file. Under today's rules, any other version with such a file is `null` or `privileged`, never `contained`.